A ticket at an architecture-software firm reads "point the new client's retained chats at the S3 bucket." The firm serves Claude to design studios through Amazon Bedrock, and the assignee has been following storage steps written for Claude Platform.

The feature is Enterprise Frontier Safeguards (EFS), which keeps retained prompts and responses in storage the customer controls. On Bedrock, that storage is set up through AWS instead. The bucket and key are saved on each end customer's Bedrock project, not on the account, using the key's ARN, the bucket's ARN and the ID of the account that owns the bucket:

```bash
aws bedrock put-project-data-retention-storage \
  --project-identifier "$PROJECT_ID" \
  --model-provider anthropic \
  --storage-destination customer_managed \
  --storage-configuration "kmsKeyArn=arn:aws:kms:us-east-1:111122223333:key/1234abcd-12ab-34cd-56ef-1234567890ab,s3BucketArn=arn:aws:s3:::amzn-s3-demo-bucket,s3BucketOwner=111122223333" \
  --region us-east-1
```

A `ConflictException` means Anthropic's approval hasn't reached AWS yet; retry in a few minutes.